**Unanimous written consents and the `/written-consent` skill**

A unanimous written consent (UWC) is a way for a board or one of its committees to approve an action without holding a meeting. According to the `/written-consent` skill in the corporate-legal plugin, also called the Corporate Counsel plugin, most routine board approvals do not need a meeting at all. The skill names five kinds of approval that happen by unanimous written consent: officer appointments, equity grants, bank authorizations, contract approvals above the officer threshold, and intercompany arrangements.

The plugin lives in Anthropic's GitHub repository anthropics/claude-for-legal. Its written-consent skill drafts a board or committee consent in the company's house format and relies on a precedent search of a consents repository to do so. Beyond the basic draft, it handles consents containing several resolutions, flags director conflicts, deals with state-law notice requirements and tracks signatories. A scope warning for major one-off actions is built in.

Everyday work is the skill's design target. It is meant for day-to-day consents that have a direct precedent in the user's repository or seed documents, with officer appointments, equity grants, annual authorizations and standard contract approvals given as the right use case. For such an action it locates a prior consent that closely matches, adapts that consent to the action now before the board, and produces a clean draft.

Five phrases signal that the skill applies: "written consent", "unanimous consent", "board consent", "consent in lieu" and "UWC". It also applies when a user simply describes an action that needs board approval without a meeting. The argument it takes is a description of that action, and its argument hint reads `[describe the action needing board approval]`.